**Quick one: where do slash commands, output styles and the turn limit go after I leave the Claude Agent SDK for Managed Agents?**

All three end up in your client. With Claude Managed Agents (beta), your code talks to a session through events: you send `user.message` and you receive `agent.message`. Slash commands and output styles get applied at those two points, either before the `user.message` goes out or after the `agent.message` arrives.

The Agent SDK's `max_turns` option, spelled `maxTurns` in TypeScript, is replaced by a count that you keep on the client side. Anthropic now runs the agent loop, and these features, which the SDK handled automatically, are part of what you take over in exchange.